During a screen share, an engineer at a game studio notices that the secret tied to the organization's webhook endpoint is visible in a pasted log. The team lead, Hana, wants the exposed value dead and a fresh one in place.

The Claude API's beta Organization endpoints have a call that replaces an organization webhook endpoint's signing secret:

```
POST /v1/organizations/webhooks/{webhook_endpoint_id}/regenerate_signing_secret
```

Two properties decide how Hana should run it. The old secret stops working immediately, which ends the exposure at once but also means that anything still relying on the old value needs the new one right away. The new secret is returned only in the response to this request, so she has to capture it from that response and store it. She therefore has the place where the secret is kept ready to update before she sends the call.